Server-tool loops in the Claude Messages API have an iteration limit, and a turn can reach that limit before Claude is finished. The response then arrives with `stop_reason: "pause_turn"`. Work resumes when the application returns the assistant content to the API so that Claude can continue. The exception is a request that has turned on Resumable Messages (beta), which comes with a different procedure for this stop reason.